External use is the Cyber Verification Program (CVP) term for security work done with Claude for your customers, or for a product your customers use. No CVP tier includes it automatically. An organization must first join CVP and be approved for internal use, which covers its own code, products, and infrastructure. After that, it needs a separate approval from Anthropic for external use, obtained through a separate application.